Two game studios under one publisher want to share a single agent server. One studio's agents publish builds, and the other's manage a storefront. Neither team should be able to reach the other's API keys, and the platform engineer hopes that a naming convention for the keys will keep them apart.

With self-hosted Claude Managed Agents, naming inside one deployment doesn't give that separation. When the server keeps vault credentials in a secret manager, it writes them under a reserved name prefix, and one identity reads that whole prefix.

The fix is a separate deployment for each studio. Each deployment needs its own identity and its own prefix or key vault. On Azure Key Vault a role covers a whole key vault instead of a prefix, so each deployment there gets a key vault of its own. On AWS Secrets Manager, each deployment sets a different `prefix` in its `secret_store` section.